**Default methods of a Claude Tag Bundle Domain that allows a host**

A Bundle Domain in Claude Tag allows or blocks requests in the sessions that can use its Bundle. When a Bundle Domain allows a named host, it covers three HTTP methods by default: `GET`, `HEAD`, and `OPTIONS`. It also has a restricting effect, because it stops other methods that only the environment allowed. The entry is created in the beta API with:

```http
POST /v1/organizations/claude_tag/bundles/{bundle_id}/domains
```